The longest conversations at a railway modeling magazine, full of attached back issues, never show up in the screening log, yet Claude answers them anyway. The screening service is an AI security server for Inference hooks, available only to Claude Enterprise organizations, running on Express behind nginx with default settings.

Transcripts are sent untruncated. The model's context window keeps bodies under about 10 MB in practice, but the protocol allows up to 64 MiB. Common defaults are far smaller: nginx `client_max_body_size` is 1 MB and Express `express.json()` is 100 kB.

A rejected body counts as a webhook failure. With failure handling set to **Allow the request**, the oversized prompt reaches the model uninspected, which matches the missing log entries. The repair is to raise both limits so that bodies up to 64 MiB get through the proxy and the JSON parser.